Microsoft sign-in for the Claude for Microsoft 365 add-in should use an access token for a gateway where possible, rather than an ID token. An ID token lasts about an hour, and Office can keep returning it after it expires. The add-in waits up to 30 minutes for a new one. A member who opens the add-in or sends a message in that time sees the connection form and may be unable to connect until Office issues a new token. The message isn't sent. Its text is usually back in the message box after connecting, if the member keeps the add-in open.